Non-engineers at Rakuten could add production-exception investigation to their own products with no dependence on the engineering team, because one agent had been distributed across teams for that purpose. It looks into exceptions in production, posts its root cause analysis to Slack and improves itself from feedback. In a Q&A with Anthropic on Claude Managed Agents, Rakuten's Yusuke Kaji credited the design to the head of the Applied AI Group, Tanapat Ratana.